Two engineers at a logistics firm keep the company's in-house chat assistant alive on top of their real jobs, and their manager is deciding whether that is worth continuing.

Carvana faced this cost with the two Slack bots it built before adopting Claude Tag. In Anthropic's case study, Alex Devkar, Carvana's SVP of Engineering and Analytics, put it this way: "Our internal tools demonstrated what was possible, but maintaining them required time and resources that could be better spent running the business." A small team had to babysit the bots alongside its real work. Access controls were the bigger challenge. The homegrown bots were limited, especially because connecting them to additional services while preserving team-specific permissions would have required significant additional work. The manager can weigh the same two burdens, upkeep and per-team permissions, for her own assistant.